Neither a notice from Anthropic nor a field on the record tells a platform that its end customer connected a Claude Platform user profile to their own Anthropic organization. A support agent who is asked to confirm the link can't look it up on the profile. The agent can instead ask the customer to check Anthropic's Verification Portal, where a linked user profile shows up in the area named **Linked accounts**.